Ibrahim tests a plugin that includes a hook for approving permission requests. He wants to know whether the hook can wave through calls that the test run is meant to block, and which calls got through because of the hook.

The `claude plugin eval` command in Claude Code addresses both. Version 2.1.327 (November 17, 2026) changed it to keep its deny rules over a plugin's permission hook, so the hook doesn't override what the evaluation denies. The release also changed the command to flag calls that the hook let through.

Ibrahim confirms his version and then runs the evaluation:

```bash
claude --version
claude plugin eval
```

On 2.1.327 or later, he can review the flagged calls to see where his plugin's permission hook granted approval.